**Q: I assume that each time I use the Clio plugin in Claude I have to start my research over from nothing. Correct?**

That assumption is mistaken. The Clio plugin for Claude lets users continue earlier conversations instead of starting over, which its marketplace listing describes as "Pick up where you left off." Four of the plugin's tools carry names tied to this work:

- `continue_conversation`
- `list_conversation_history`
- `get_conversation_messages`
- `get_conversation_metadata`

A lawyer who began researching a question earlier can return to that conversation and carry on from there. The plugin requires Clio Work, and available features depend on the user's plan.